**Transaction Bundle (FHIR)**

A transaction Bundle is a FHIR Bundle whose entries are handled atomically, meaning all-or-nothing. Either every entry succeeds together or the entire bundle fails. As the bundle reference in the `fhir-developer` skill of Anthropic's Claude for Healthcare plugin describes it, this type is meant for related data that must succeed together, and its result is one success or one failure for the whole bundle.

```json
{
  "resourceType": "Bundle",
  "type": "transaction"
}
```